# Code review: adding compaction to a Boto3 call to Claude on Amazon Bedrock

**Existing code.** The service calls Claude Opus 4.6 on the `bedrock-runtime` endpoint with Boto3, the AWS SDK for Python:

```python
bedrock = boto3.client(service_name="bedrock-runtime")
body = json.dumps(
    {
        "max_tokens": 256,
        "messages": history,
        "anthropic_version": "bedrock-2023-05-31",
    }
)
response = bedrock.invoke_model(
    body=body, modelId="global.anthropic.claude-opus-4-6-v1"
)
content = json.loads(response.get("body").read()).get("content")
```

Here `history` is the list of conversation messages.

**Comment 1: the baseline is correct.** The model is passed as `modelId` and kept out of the JSON. The body carries `max_tokens`, `messages` and `anthropic_version`, and the response is parsed before `content` is taken.

**Comment 2: the proposed header won't work.** The pull request description plans to turn on compaction on demand, the beta that summarizes a conversation, by attaching `compact-2026-09-04` as an HTTP header. InvokeModel ignores that route: betas come from the body's `anthropic_beta` array.

**Comment 3: the Anthropic Python SDK handles the placement.** It calls the same InvokeModel API on this endpoint, as the `ant` CLI does. Give it `betas`, and it writes the value into the body:

```python
from anthropic import AnthropicBedrock

client = AnthropicBedrock(aws_region="us-west-2")
response = client.beta.messages.create(
    model="global.anthropic.claude-opus-4-6-v1",
    max_tokens=16000,
    betas=["compact-2026-09-04"],
    messages=history,
    compaction={"type": "summarize"},
)
```

The beta name is sent together with the beta's own parameter, which here is `compaction`.

**Comment 4: pin the dependency.** With Boto3 we chose `anthropic_version` ourselves. The latest Anthropic SDK would send `2026-10-21`, which models numbered 4.6 or lower don't support on Bedrock and which can produce a 400 error. Install with `pip install -U "anthropic[bedrock]<2"` and pin the version.